**Letting users see when the agent draws on memory**

Users of Ibrahim's writing-assistant interface are puzzled when the agent mentions a preference from an earlier day. They ask where the detail came from, and his interface has nothing to show them.

Version 0.2.105 of the Claude Agent SDK for TypeScript added two pieces of data for SDK renderers, meaning applications that display the SDK's message stream. The first is the `system/memory_recall` event. The second is a `memory_paths` field on `system/init`, the session's initialization message. Both were added so that renderers can surface memory operations.

Ibrahim can read `memory_paths` when `system/init` arrives, and he can display a small indicator whenever a `system/memory_recall` event appears in the stream. His project needs version 0.2.105 or later of the TypeScript SDK to receive them.